**Q: I found a RUNBOOK.md in the Probe SDK folder of the Zoom plugin. Does the skill need that file to work?**

No. The file is `skills/probe-sdk/RUNBOOK.md` in the partner-built Zoom plugin, which lives in Anthropic's knowledge-work-plugins repository on GitHub. Its title is "Probe SDK 5-Minute Preflight Runbook," and it describes itself as a recommended operational convention rather than a required skill file. The entrypoint of the skill is `SKILL.md`.

The runbook's purpose is timing: it's a short checklist to go through before deep debugging of a Zoom Probe SDK integration. It covers the integration surface, required inputs, call order, state handling, cleanup, a few quick probes and a decision tree for common failures.